# Worked example: model defaults and an effort cap in Claude Desktop

An administrator on Azure AI Foundry wants a default effort of `medium`, a start on the default model every time, and one model limited to `high`. Claude Desktop v2.110.0 (2026-09-15) added the keys for all three goals.

The fleet-wide part, as JSON for a local file or bootstrap remote configuration:

```json
{
  "inference": {
    "baseUrl": "<Azure AI Foundry base URL>"
  },
  "models": {
    "defaultEffort": "medium",
    "alwaysStartWithDefault": true,
    "catalogEnabled": true,
    "catalogUrl": "<model catalog URL>"
  }
}
```

For plist or registry deployment, the same settings have MDM names:

| JSON path | MDM key | Type |
| - | - | - |
| `inference.baseUrl` | `inferenceFoundryBaseUrl` | string |
| `models.defaultEffort` | `defaultModelEffort` | enum |
| `models.alwaysStartWithDefault` | `alwaysStartWithDefaultModel` | boolean |
| `models.catalogEnabled` | `modelCatalogEnabled` | boolean (model catalog metadata) |
| `models.catalogUrl` | `modelCatalogUrl` | string |

The per-model limit lives elsewhere. The administrator sets `maxEffort` to `high` on that model's `inferenceModels` entry. Both `defaultModelEffort` and `maxEffort` use the scale `low`, `medium`, `high`, `xhigh`, `max`, so this cap hides `xhigh` and `max` for the model in Chat, Cowork and Code. The app never requests those levels, and Code sessions are held to the cap.

Two cautions apply. A value that the app does not recognize caps the model at `low`. Devices older than v2.110.0 ignore `maxEffort` and continue to offer every level.

That release also added `inferenceCredentialHelperArgs` (`inference.credential.args`) for helper script arguments and `scheduledTasksEnabled` (`workspace.scheduledTasksEnabled`), which this example does not need.